**In how many ways can a ban or restriction on a Claude API user profile end, and which of them map to a webhook event?**

There are three ways, and two are event triggers:

| How the enforcement action ends | Triggers `user_profile.enforcement_action_resolved`? |
| --- | --- |
| Anthropic resolves it | Yes |
| Its `expires_at` time passes | Yes |
| The profile is deleted | No |

Deleting a profile ends its open actions without that event, so if you keep local records of open actions, close them in your own deletion code instead of waiting for a notification.

The event belongs to organization webhooks, which are in beta on the Claude API (header `webhooks-2026-10-07`). Its delivery isn't live: Anthropic doesn't send it in any of the three cases.